**`anthropic-version: 2026-10-21` in the batch results examples**

`anthropic-version` is an optional header on Retrieve Message Batch results (`GET /v1/messages/batches/{message_batch_id}/results`), the endpoint that streams a Message Batch's results as `.jsonl`. The curl examples for it set the value `2026-10-21` everywhere: on the Claude API, on Claude Platform on AWS, and on Google Cloud (Anthropic managed). Each of the three commands includes this identical line:

```bash
-H 'anthropic-version: 2026-10-21'
```